**`$.store`, `$.session.messages()`, and `$.session.redact` limits**

`$.store`, `$.session.messages()`, and `$.session.redact` are parts of the mods API in Claude Code, and each has a size limit. `$.store` holds 4 MiB of JSON in total. `$.session.messages()` returns the newest 4,096 entries. `$.session.redact` accepts text of up to 100,000 characters, and a call with longer text rejects.